**Is a refusal the end of the road for a request?**

*As I understand it, once the Claude API returns `stop_reason: "refusal"`, all I can do is show the user an error. Right?*

You have another option: retry the refused request on a fallback model, meaning a different model that gets the request next. The retry can happen server-side, or you can write it in your own client.

A `refusal` stop reason on the Messages API means that Claude declined to respond. It arrives in the body of a successful response and not as a 4xx or 5xx HTTP error, so detect it by checking `stop_reason`. Read `stop_details` on that response, then retry. If the request enables Resumable Messages (beta), follow that feature's steps for `refusal` instead.